**Q: Our users complain about clicking approve during long tasks. Is there an admin switch in a third-party (3P) Claude Desktop deployment that lets them skip the prompts?**

Claude Desktop v20.3155.1 (2026-12-24) added `skipApprovalsEnabled` for 3P deployments, off by default. When you set it to `true`, people can pick "Skip all approvals" for tasks. Claude then uses tools, edits files, and fetches web pages without asking.

That freedom can put your organization's data at risk, so weigh it before enabling the setting. Your own tool rules still hold: a tool that you blocked stays blocked, and a tool that you set to `ask` still prompts, even in a task where the person chose "Skip all approvals". The setting makes the option available, and the person is the one who picks it.